Because analysts at a freight brokerage open spreadsheets in a browser tab, a developer assumes their Claude add-in conversations live in the cloud list and searches there without success.

The Compliance API files Claude for Microsoft 365, the Claude add-ins for Excel, PowerPoint, Word, and Outlook, under its local session endpoints. That holds for the Microsoft 365 web apps as well as the desktop apps. A Claude Enterprise organization finds these sessions at `/v1/compliance/apps/sessions/local`, and coverage is stable.

The `product_surface` field in responses names the app, which a Python lookup can turn into a label:

```python
MICROSOFT_365_APPS = {
    "office_agents/excel": "Excel",
    "office_agents/powerpoint": "PowerPoint",
    "office_agents/word": "Word",
    "office_agents/outlook": "Outlook",
}
```

A bare `office_agents` value does not say which app was used and may also come from the Google add-ins, so it needs its own fallback label.